Subscribers using Claude Code in fullscreen mode had one command that led with plan limits and another that led with cost after version 2.1.326 (November 16, 2026). To see cost at the top, they could run `/cost`, which kept starting with it. To see plan limit bars before the session cost, the command was `/usage`.